**Setting a token budget for thinking, per model**

To have a self-hosted Claude Managed Agents server send a thinking budget measured in tokens, an operator works in the model's entry of `models.settings`, where the server's model catalog is adjusted. The server can request one of two thinking modes, `adaptive` or `enabled`, and the budget accompanies the `enabled` mode. The field `thinking` selects the mode, and the field `thinking_budget` holds the number of tokens.